Claude for Government, Anthropic's FedRAMP High authorized product, is open to government agencies in the United States at the federal, state, and local levels. Qualifying public sector organizations can use it as well. Eligibility also extends beyond government itself to organizations that support government work, and Anthropic gives government contractors as an example of that group.